`claudeAiImport.automatic3pImport` brings content to a computer's new organization in third-party deployments of Claude Desktop, and v2.31226.0 (2026-10-08) extended what it carried. The added items were Cowork artifacts, projects, memory and global instructions; scheduled tasks from both Cowork and Code; uploaded plugins; and saved skills. It also brought the optional plugins a user had switched on, when they came from the organization's plugins directory or from a marketplace served from its gateway's or bootstrap server's own address.